# Troubleshooting: a session monitor for Claude Managed Agents keeps getting rate-limited

**Symptom.** An internal monitor watches running sessions in Claude Managed Agents (beta, header `managed-agents-2026-04-01`). It creates nothing, yet its calls are being throttled.

**Check the read volume first.** Retrieve, list and stream calls are read endpoints, and an organization gets 1,200 read requests per minute. Suppose the monitor retrieves 150 sessions once every 5 seconds. Each session then costs 12 requests per minute, for a total of 1,800, which is 600 over the limit. Retrieving each session every 10 seconds brings the total down to 900.

**Count everyone in the organization.** Managed Agents rate limits are applied for each organization. If a second service in the same organization lists sessions or opens streams, its requests draw on the same 1,200 per minute. A monitor at 900 leaves only 300 for everything else that reads.

**Include stream requests in the tally.** Moving from polling to streaming does not move the monitor out of the read category, because stream is one of the read operations.

**Don't look at the wrong number.** The figure of 300 requests per minute belongs to create endpoints. It is a separate limit, so low create traffic does not explain or fix a monitor that only reads.

**If the arithmetic is under 1,200.** The endpoint limits are not the only constraints. Organization-level spend limits and usage-tier rate limits also apply to Managed Agents, so review those for the organization before assuming that the request count is wrong.